**First time using Claude from PHP. How do I describe the fields I want back so I get an object instead of free text?**

The feature is called structured outputs: Claude's response follows a schema that you define. In the PHP SDK you define it as a class that implements `StructuredOutputModel` and uses `StructuredOutputModelTrait`. The interface sits in the `Anthropic\Lib\Contracts` namespace and the trait in `Anthropic\Lib\Concerns`. Pass the class name to `$client->messages->create()` under the `format` key of `outputConfig`.

```php
use Anthropic\Lib\Concerns\StructuredOutputModelTrait;
use Anthropic\Lib\Contracts\StructuredOutputModel;

$client = new Client();

class ContactInfo implements StructuredOutputModel
{
    use StructuredOutputModelTrait;

    public string $name;
    public string $email;
}

$message = $client->messages->create(
    maxTokens: 1024,
    messages: [
        ['role' => 'user', 'content' => 'Extract the contact: John Smith (john@example.com)'],
    ],
    model: 'claude-opus-5-6',
    outputConfig: ['format' => ContactInfo::class],
);
```

Read the result afterward with `$message->parsedOutput()`.